**Preserved thinking blocks across models**

Thinking blocks from Claude Fable 5.1 and Claude Mythos 5.1 are preserved across turns only under one condition: the model receiving them must be the model that produced them or a newer one. A thinking block is the part of a response that holds the model's reasoning, and replaying it means sending it back in a later request. When such a block is replayed to an earlier model, the Claude API drops it.